# The `/brief` skill in Anthropic's legal plugin

Anthropic's GitHub repository anthropics/knowledge-work-plugins contains a legal plugin for in-house legal teams. It is designed primarily for Cowork, Anthropic's agentic desktop application, and it also works in Claude Code. One of its skills, named `brief` and defined in `legal/skills/brief/SKILL.md`, generates contextual briefings for legal work. It has three modes: daily brief, topic brief and incident brief.

Each mode answers a different situation. A lawyer who is starting the day may want a scan of legal-relevant items across email, calendar and contracts. One who is researching a specific legal question may want it traced across internal sources. A third may face a developing situation, such as a data breach, litigation threat or regulatory inquiry, and need context rapidly.

The user selects a mode with the first word after the command:

```
/brief daily              # Morning brief of legal-relevant items
/brief topic [query]      # Research brief on a specific legal question
/brief incident [topic]   # Rapid brief on a developing situation
```

The skill's metadata sums up these options in an argument hint:

```
argument-hint: "[daily | topic <query> | incident]"
```

When a user gives no mode, the skill tells Claude to ask which type of brief the user needs.

A warning applies to all three modes. The `/brief` command assists with legal workflows but does not provide legal advice, and its briefings should be reviewed by qualified legal professionals before anyone relies on them.